During code review, Jonas notices that a junior colleague copied a Zoom request path out of a sample workflow in the Zoom plugin's files. He wants to know whether samples are the right place to take path names from.

They are not, according to the QSS reference in the partner-built Zoom plugin for Claude (anthropics/knowledge-work-plugins). That file, `skills/rest-api/references/qss.md`, says it is meant for endpoint discovery and inventory of the Zoom QSS API. The rest-api skill's `examples/` directory, which it links as `../examples/`, is for orchestration patterns and is not the canonical source of path names. The reference's own methods and paths are generated from the official Zoom API Hub `paths` object.

Jonas can ask his colleague to keep the orchestration pattern from `examples/` and verify each QSS path, such as `/metrics/webinars/{webinarId}/participants/qos_summary`, against `qss.md`.